A freelance build engineer, Tomasz, has inherited a fitness studio's React Native app that is getting embedded Zoom meetings. Before changing the Android build files, he wants to know which language level Zoom's own example code compiles for.

The Zoom plugin for Claude, a partner-built plugin in the GitHub repository anthropics/knowledge-work-plugins, records the answer in the Android setup notes for the React Native Meeting SDK: the SDK sample uses Java/Kotlin target 17. The target is the Java version that the Java and Kotlin code is compiled for.

The notes list this number among their observed setup details, so it describes what the sample does. They also say to always verify against the app's React Native/Gradle/Kotlin compatibility matrix. Tomasz takes 17 as his reference point and checks it against the versions of those three tools in the studio's project.